**Which models can back up Claude Opus?**

*Opus 5.6, 5.5, 5. What can each one fall back to after a refusal?*

For a `fallbacks` list on the Claude API, or a retry that redeems fallback credit, the target has to be a permitted fallback model of the Opus version you requested:

- A request to Claude Opus 5.6 can move to `claude-opus-5-5`, `claude-opus-5` or `claude-opus-4-8`.
- A request to Claude Opus 5.5 can move to `claude-opus-5` or `claude-opus-4-8`.
- A request to Claude Opus 5 has a single choice, `claude-opus-4-8`.

So `claude-opus-4-8` is the one entry valid for all three, and `claude-opus-5-5` is valid only behind Claude Opus 5.6. A retry without a credit token isn't bound by these sets.